The version string `code_execution_20260521` arrived for the Claude API's code execution tool on June 11, 2026. What it added was a disclosure. The tool description under this version states the execution time limit of 90 seconds per cell, which lets Claude budget cells that will run for a long time. A request selects the version through the tool's `type`, and no beta header is required.

```
"type": "code_execution_20260521"
```